**Q: We just turned on OpenTelemetry export for Claude Code. Is there an event I can alert on when calls to Claude fail?**

Yes. Claude Code logs `claude_code.api_error` whenever an API request to Claude fails, and its `event.name` attribute is `"api_error"`. Besides the standard attributes, it carries `event.timestamp` (ISO 8601), `event.sequence` (a per-process counter for ordering events), `model` (for example "claude-sonnet-5"), `error` (the error message), `duration_ms` (request duration in milliseconds), `request_id`, `speed`, `query_source` and `effort`.

It's an event, so it travels through the logs exporter. Make sure that exporter is configured:

```bash
export CLAUDE_CODE_ENABLE_TELEMETRY=1
export OTEL_LOGS_EXPORTER=otlp
export OTEL_EXPORTER_OTLP_PROTOCOL=grpc
export OTEL_EXPORTER_OTLP_ENDPOINT=http://localhost:4317
```